Isolation around a local Model Context Protocol (MCP) server is the job of the host application and of whoever operates the machine, not of the protocol or its SDKs. The decisions that matter are made before launch. One is provenance, meaning what you install. The other is isolation, meaning how you run it. If a server should run at reduced privilege, you have to enforce that boundary yourself by using a container, a sandbox or a VM.